**Do I have to write the token exchange and refresh logic?**

*My job has an identity JWT and an `org:admin` federation rule. Do I code the swap for an access token myself?*

That depends on the client. With Workload Identity Federation, a workload using the Claude SDK or the `ant` CLI does not perform the exchange itself. The client exchanges the identity token on the first request. Before the resulting access token expires, it reads the identity token again and repeats the exchange.

A workload that calls the Claude Admin API with curl has to do the work. It exchanges the JWT for a short-lived `org:admin` bearer token, using the same token exchange as any other federated workload, and sends the result in the `authorization: Bearer` header.